`RegExp.prototype.test` is the JavaScript method Claude Code uses on a hook `matcher` that takes the regular-expression path, and it succeeds when the pattern matches anywhere in the value. As a result, `Edit.*` catches `NotebookEdit` as well as `Edit`. Add anchors, as in `^Edit$`, for a whole-string match. `^Notebook` matches any tool whose name begins with `Notebook`, and `mcp__memory__.*` matches every tool from the `memory` MCP server.

```json
{
  "hooks": {
    "PreToolUse": [
      {
        "matcher": "^Edit$",
        "hooks": [
          { "type": "command", "command": "/path/to/check.sh" }
        ]
      }
    ]
  }
}
```